The character counter in a hair salon's text-reminder tool reports a length of 1 for every message Claude drafts. The developer sent the prompt as a plain string and assumed the reply's `content` would be a string as well, so the code measured it directly.

Requests and responses differ here in the Claude Messages API. In a request, a message's `content` may be either a string or an array of blocks:

```json
{"role": "user", "content": "Hello, Claude"}
```

A response returns `content` as an array of blocks:

```json
"content": [{"type": "text", "text": "Hello!"}]
```

The counter was counting blocks, not characters. It should pick out the blocks whose `type` is `"text"` and measure their `text` values, bearing in mind that the array can also hold `thinking` and `tool_use` blocks. Because requests accept arrays, the same `content` can go back unchanged as an `assistant` message when the salon asks for a shorter draft.